Three days into the vote on his Model Context Protocol (MCP) proposal, Yusuf spots a design flaw and wants to restructure a message format. Several Core Maintainers have already voted yes, and he hopes to keep that support.

He cannot keep those votes. The voting record for a Specification Enhancement Proposal (SEP) lists both the eligible voters and the specific revision being voted on, so each vote applies to that version of the text. If the proposal changes materially while the vote is open, it returns to review, and votes cast for the earlier revision do not carry over to the new one. Making the fix now means Yusuf's SEP goes back to review and has to win its votes again.